`M5_BUDDY_DIR` is an environment variable read by the m5-onboard skill of the cwc-makers plugin when `install_apps.py` resolves `--src buddy`. The skill reserves it for the unusual case of an M5Stack app bundle that lives outside the clone, such as a fork or a customized bundle. On Unix it is set like this:

```bash
export M5_BUDDY_DIR=/path/to/buddy/device
```

In PowerShell:

```powershell
$env:M5_BUDDY_DIR="C:\path\to\buddy\device"
```